Establishing patterns that work is the reason to note successful testing approaches in CLAUDE.md, the project-memory file written for future Claude sessions. Such a note might say which test helper to use for API endpoints, for instance `supertest` with the helper in `tests/setup.ts`, or that mocking should use factory functions in `tests/factories/` rather than inline mocks. Both examples are taken from update-guidelines.md, the reference file behind the claude-md-improver skill in Anthropic's CLAUDE.md Management plugin.